**How big must a score gain be before I believe it, given that the prompt I'm editing generates the memory store my eval reads from?**

It has to exceed the spread you get from changing nothing. Before you start hill-climbing your Claude-powered app (the loop of editing and re-running a fixed eval), leave the baseline prompt exactly as it is and rebuild the memory store two or three times. Score every one of those builds in the same way. Since the prompt never changed, the gap between their scores comes from rebuilding alone. Treat that gap as the floor: the effect of a single edit has to clear it. The same procedure applies to other generated artifacts, such as a retrieval index or a synthesized corpus.